**Q: What values can `type` take in the response when I delete a skill version with the Claude API? I'm writing a switch statement.**

Just one. The Delete Skill Version endpoint of the Claude API, `DELETE /v1/skills/{skill_id}/versions/{version}`, returns a `DeletedSkillVersion` object, and its `type` field describes the deleted object type. For Skill Versions that field is always the string `"skill_version_deleted"`, which is also its default. A switch over this response needs a single case for that value. To learn which version was removed, look at the `skill_version_id` field of the same object, since `type` is identical for every deleted version.